**I cranked `MAX_MCP_OUTPUT_TOKENS` way up, yet Claude Code still dumps my MCP tool's big result into a file. Is the variable broken?**

It isn't broken; a separate rule is at work. When an MCP tool doesn't carry the `anthropic/maxResultSizeChars` annotation and returns a successful text result of more than 50,000 characters, Claude Code saves that result to a file. This happens no matter what `MAX_MCP_OUTPUT_TOKENS` is set to, so a higher token value won't change it.

`MAX_MCP_OUTPUT_TOKENS` is the token maximum for MCP tool responses, 25000 by default. The 50,000-character rule concerns tools lacking the annotation. A tool that declares `anthropic/maxResultSizeChars` uses its declared character limit for text content instead.